**Four v2 method names collapse into two for user and assistant blocks (Claude API, Java)**

Sending a user or assistant message as a list of content blocks needed a different method name in beta and non-beta code under v2 of the Claude API Java SDK. Version 3, which sends API version `2026-10-21`, has one name per role. The edit applies wherever code uses the builder of `MessageCreateParams`, `StructuredMessageCreateParams`, `MessageCountTokensParams`, or `BatchCreateParams.Request.Params`.

| v2 name | v3 name |
| --- | --- |
| `addUserMessageOfBlockParams` | `addUserMessageOfContentBlockParams` |
| `addUserMessageOfBetaContentBlockParams` (beta) | `addUserMessageOfContentBlockParams` |
| `addAssistantMessageOfBlockParams` | `addAssistantMessageOfContentBlockParams` |
| `addAssistantMessageOfBetaContentBlockParams` (beta) | `addAssistantMessageOfContentBlockParams` |